"Where is the Transcripts tab?" A developer testing a Claude-based chore planner for shared houses is verifying his eval report against a colleague's checklist, which mentions chart ticks, diff drawers and message bubbles. His page has none of them.

His `report.html` came from `build-report-lite.mjs`, the claude-api skill's lite builder, which is used when the full `build-report.mjs` is absent. The lite report needs fewer checks. He confirms that the header shows the expected count of variants (versions of the app under test) and the expected count of cases. He also confirms that every per-variant column contains numbers. A blank column means that `grade` is not a `{metric_id: number}` dict, or that every repeated run had a non-ok `status`. The colleague's items on the Summary chart, the diff drawers, the Transcripts tab and the Eval table apply to the full viewer, so he skips them.